A variable on a Claude Code cloud environment can lose the end of its value if that value contains `#` and isn't quoted, since the character starts a comment and the rest of the line is discarded. Quoting prevents this, and a value that runs over several lines calls for quotes too. Matching quotes never end up in the value itself, while a simple entry such as `NODE_ENV=development` works without them. These rules come from the `.env` format that cloud environments use, with one `KEY=value` pair per line.